**Data isolation as a division of labor**

Data isolation, when hill-climbing a Claude-powered app (changing it round by round and re-scoring it on a fixed eval), rests on two roles with different views. The analyzer subagent reads transcripts and proposes changes, but it is given train-split data only. The outer session, which runs the loop, does not read transcripts and sees scores only when choosing changes. Since the proposer never sees anything but train, held-out test cases have no path into a proposed change.